**Q: I shared my referral link for the Claude 4 Invite Sweepstakes. Which of my details did Anthropic say it would use to run the contest?**

The privacy clause of the 2025 Claude 4 Invite Sweepstakes named two things: your email address and your referral link information. Anthropic used them to administer the contest, as set forth in Anthropic's Privacy Policy. Both played a part in how the promotion worked. Entries were earned when new users signed up for Claude.ai through the unique link found at https://claude.ai/invite and sent Claude at least one message, and email was the channel for notifying potential winners.